Two installs of a Claude Enterprise MCP tunnel might run on one cluster while a third sits stopped. All three need their certificate authority (CA) fingerprints printed, because sharing a cluster or host, or being stopped, exempts no install. An added host brings no separate CA, as it uses its first host's. Collecting these fingerprints makes up the audit step called "List the CAs in use."